The sibling fields `networking` and `injection_location` scope a Claude Managed Agents `environment_variable` vault credential along different axes. Within `networking`, `allowed_hosts` names the hosts that a request carrying the substituted secret can target. `injection_location`, shaped `{header: bool, body: bool}`, names the parts of the outbound request into which the secret is substituted. Neither setting depends on the other, and the chosen locations apply across every host in the allowed list.

```json
"networking": { "type": "limited", "allowed_hosts": ["api.notion.com"] },
"injection_location": { "header": true, "body": false }
```